**Where does my custom tool's output go?**

*The agent in my Claude Managed Agents session called one of my custom tools and I have the output ready. Should I paste it into a regular user message?*

Use the event built for this job, `user.custom_tool_result`, which provides the result for a custom tool call. A `user.message` is for user messages, and `user.tool_confirmation` only approves or denies a call that paused for approval.

While a session is blocked on the custom tool result, it is idle with `stop_reason: requires_action`, meaning that it is waiting on your client. Send the `user.custom_tool_result` event with `POST /v1/sessions/{id}/events`. From the Python SDK, put it in the `events` list of `client.beta.sessions.events.send(session.id, events=[...])`.